A core feature of the Model Context Protocol (MCP) that gives little back still has costs: all clients and servers carry its burden, the protocol evolves more slowly, and newcomers have more to learn. For that reason, features that few implementations adopt, that duplicate existing alternatives, or that cost too much to implement for their value are considered for removal, so that the specification remains minimal and focused. This reasoning motivates SEP-2577, the proposal of 2026-04-14 that deprecates Roots, Sampling and Logging.